If a Zoom Video SDK app on Windows fails right away when joining a session, there are two places to look. The session token may be invalid or expired, or the session fields (`sessionName`, `userName`, role type) may be mismatched. That diagnosis is the first branch of the Fast Decision Tree, part 7 of the Video SDK Windows 5-Minute Preflight Runbook in the partner-built Zoom plugin for Claude, hosted in Anthropic's anthropics/knowledge-work-plugins repository.